The supervisor, the Claude Code process that stops and restarts background sessions for agent view (research preview), can itself restart into a new Claude Code version. In v2.1.206, what follows that restart changed: the supervisor began restarting the remaining idle background sessions onto the new version in the background. Before that release it moved them over only a few per minute.